**A captured delivery sent again**

Diego's deployment agent acts on notifications POSTed by a Model Context Protocol (MCP) server. During testing he resends a request captured an hour earlier. The signature still matches, and the agent starts work a second time.

His receiver lacks the replay defences that the MCP Events Extension (SEP-3415, created 2026-10-05, status Final) defines for webhook mode:

- **Freshness window:** check the `webhook-timestamp` header and reject the delivery after 5 minutes.
- **Deduplication:** track `webhook-id` values so that a repeated delivery is not processed again.
- **Challenge nonce:** the nonce used in endpoint verification, the check required before delivery is activated, is single-use and short-lived.

With the timestamp check, Diego's hour-old request is rejected. A copy resent within 5 minutes is caught by `webhook-id` deduplication.